The founder of a language-tutoring app notices that a few heavy users consume far more of the model's output than everyone else. He wants to cap that usage on his chat endpoint and also catch messages that try to override the tutor's instructions.

In the Arcjet plugin for Claude, the description of `add-ai-protection` fits his problem. The marketplace listing says it adds security protection to AI/LLM endpoints and non-HTTP code paths, with prompt injection detection, PII (personally identifiable information) blocking, and token budget rate limiting, which limits use by the tokens, or units of text, that a model processes. That skill is deprecated, however. Its entry opens with "Deprecated: use the `arcjet` skill instead." He should therefore use `arcjet`, the skill in the same plugin that replaces `add-ai-protection` and whose listed coverage includes rate limiting and prompt injection.